Knowing which hookify rules exist, and whether each is on or off, takes two frontmatter fields per rule file: `name` and `enabled`. Claude collects them by running the Glob tool with the pattern `.claude/hookify.*.local.md`, reading every file it returns and assembling the results into a list of rules and their current state. These are the first two steps of the configure command in Anthropic's hookify plugin, the command that enables or disables rules interactively.